A security analyst at a shipping company watches one set of dashboards all day. Every business application reports into them except Claude, which the company has just rolled out, and she would rather not open a separate screen for one tool.

The Claude Compliance API fits this goal. Security and compliance platforms have built integrations on top of it, so a team can monitor Claude activity within the tools it already uses. Once an integration is connected, Claude activity flows into the same dashboards and workflows as every other application.

The Compliance API is available to Claude Enterprise plans and Claude Platform customers. On Claude Enterprise, the organization's Primary Owner enables it, an access key is created, and the instance is connected to a supported security platform. Claude Platform customers contact their Anthropic sales team.